The RTMS SDK handles the Zoom RTMS lifecycle flow automatically, according to the RTMS lifecycle document in the partner-built Zoom plugin (anthropics/knowledge-work-plugins repository). That flow runs from a meeting, webinar or session starting through to media streaming, and includes handshakes on a signaling WebSocket and a media WebSocket, the client-ready message, and heartbeat replies. The alternative, the manual WebSocket approach, leaves the developer to implement the flow in full. The document links an SDK Quickstart for the first route and a Manual WebSocket guide for the second.